**Q: The bottom of my Claude Code `/usage` screen says `f to fix 2 of 3`. What happens if I hit it? Will it edit files without asking?**

Pressing `f` (Claude Code v2.1.305 or later) applies the recommendations Claude Code can act on from the plan usage breakdown, which appears on Pro, Max, Ultra, Team, and Enterprise plans. It works in two stages:

1. Once any turn in progress has finished, Claude Code runs every `/effort` command that appears in a row without the word `run`.
2. Claude receives a single prompt containing one step for each remaining row it can act on.

That prompt instructs Claude to show you every change before it makes it. The `/effort` commands in stage one are run by Claude Code itself.